**Q: I wrote `model: sonnet` in my Claude Approvals classifier, so its behavior is fixed until someone edits the file in a PR, right? A teammate says to pin an exact ID.**

No, `sonnet` names a model family, and a family isn't fixed. When `def.yml` names one, the classifier's model, cost, and answers can change with no pull request.

Your teammate's option has its own risk. If `def.yml` names an exact Claude API model ID, the classifier stops loading when that model is retired. Choose between the two with both effects in mind: a family can change without an edit, and an exact ID works only until that model's retirement. Claude Approvals is in public beta on Team and Enterprise plans.